Output token billing applies to a Claude thinking block a single time, when the block is generated. What follows depends on the model. Where the Claude API keeps thinking blocks from previous turns, as it does by default on Claude Opus 4.5 and later Opus models, a kept block becomes part of the input of later requests. In those requests it is billed as input tokens, the same as the rest of the conversation history.